**Tokens that outlive the server**

A platform team lead, Dmitri, notices that his developers try local Model Context Protocol (MCP) servers for a week and then delete them. The tokens those servers were given stay valid for months afterwards.

Two practices give stronger credential isolation. The first replaces static tokens with short-lived credentials, issued at launch time by a secrets manager or broker. Each server receives a credential when it starts, and that credential does not remain valid for long.

The second covers removal. When someone decides to remove a local MCP server, anything that server held should be rotated, since deleting the server's configuration entry does not invalidate the secret. Dmitri adds rotation to the team's removal checklist. Both practices go further than the basic default, which is one narrowly scoped token per server passed through its per-server config.